Tomasz, a platform engineer, was given the Claude Ship Admin permission so that he could get Claude fixing pull requests for his team. He isn't an Owner of the Claude organization, and he wonders whether he can finish the job alone on a Friday afternoon.

His permission lets him set up PR Steward, the feature that pushes commits addressing review feedback, but some steps still need an Owner. Before he starts, Tomasz asks an Owner to add usage credits, which pay for PR Steward's work, and to turn on the GitHub connector.

During setup, he needs that Owner twice more at most. The Owner sets PR Steward's monthly spend limit, and the Owner chooses a build environment if PR Steward needs one. Tomasz messages the Owner in advance so that she's available for those steps.